To find out whether a memory in a Claude API memory store (beta) has changed, an application does not need to download the text. It can request the memory with `view=basic`, which makes `content` come back as `null`, and compare two other values with those it saw earlier. Those values are `content_sha256` and `content_size_bytes`, which a `BetaManagedAgentsMemory` object always has set, regardless of the view.